Seven platforms share one route to non-beta support for several tool calls in a Claude response. Amazon Bedrock, Amazon Bedrock (bedrock-runtime), and Claude Platform on AWS have it. So do both forms of Claude Models on Google Cloud, Anthropic managed and Google managed, along with Microsoft Foundry and the Claude API. On each one, parallel tool use is marked Available for all models when requests go through the Messages API.